`role: "system"` messages added partway through a conversation, known as mid-conversation system messages, carry instruction changes and tool changes on Claude Fable 5.2. They exist only on platforms that offer them. Using them avoids editing `system` or `tools`, an edit that would invalidate later thinking blocks and fail the prefix check with a 400 error. Shrinking the context is a separate job, and server-side compaction or context editing handles it without invalidating those blocks.